**Reports by project and project tag: status and prerequisites**

Reports by project and project tag are a beta part of the Usage and Cost Analytics API, and their beta header is `analytics-usage-cost-2026-08-24`. Access to project tags is a requirement: an organization without it receives a `400` error. If something goes wrong and you call the API through an SDK or the `ant` CLI, the opening troubleshooting step is to confirm that you're running the latest version.